Halfway through a long refactoring run, the developer of a chess-tournament site learns that the GitHub token given to the agent is being replaced. Her first idea is to discard the run and start another with the new secret.

Claude Managed Agents lets her rotate the token on the existing session instead. The mounted repository is a session resource with its own ID, and its `authorizationToken` can be updated. In the Java SDK's beta namespace, she lists the session's resources to find that ID and then sends the new token:

```java
import com.anthropic.models.beta.sessions.resources.ResourceUpdateParams;

var listed = client.beta().sessions().resources().list(session.id());
var repoResourceId = listed.data().get(0).asGitHubRepository().id();

client.beta().sessions().resources().update(repoResourceId, ResourceUpdateParams.builder()
    .sessionId(session.id())
    .authorizationToken("ghp_your_new_github_token")
    .build());
```

The params carry two values, the session ID and the replacement token. This call changes the token on the repository resource; the GitHub MCP credential is held separately, in a vault.